**Q: Does the docx skill in the resume-generator demo say anything about how the scripts Claude generates should be written?**

It has a short set of code style guidelines, marked as important. When generating code for DOCX operations, the docx skill in the resume-generator demo of the anthropics/claude-agent-sdk-demos repository tells Claude three things: write concise code, avoid verbose variable names and redundant operations, and avoid unnecessary print statements. The skill's DOCX code includes JavaScript or TypeScript files that create new Word documents with docx-js, and Python scripts that edit existing documents with the Document library.